**Sealed Safety Data storage setting in the Claude Console**

**Sealed Safety Data storage** is the Claude Console setting that points a workspace at your own bucket under Enterprise Frontier Safeguards (EFS, in beta) customer-owned storage. Once the bucket has passed its test, open the workspace's Data retention page, select the **Enterprise Frontier Safeguards** card, pick the bucket under this setting, and save the workspace. Repeat this for every workspace that should use the bucket. The change doesn't take effect right away, so make it before the workspace carries traffic that you need stored there.